The ZDR status of Claude's PDF support is "eligible," where ZDR stands for zero data retention. PDF support is the Claude Platform feature that extracts text, analyzes charts, and interprets visual content in documents. Its eligibility comes with one qualification: restrictions apply to Covered Models. Eligibility of the feature therefore should not be read as unrestricted ZDR for every model that can process a PDF.